**Does the member-removal response still echo `group_id`?**

*Quick one. Offboarding script, Claude Enterprise RBAC groups, logs which group a user was removed from. Moving to API version `2026-10-21`.*

It doesn't. On `2026-10-21` the group's identifier comes back as `rbac_group_id`, and `group_id` is no longer in the response. The change covers all three RBAC group member operations: list, add and remove. If the script also lists members before removing them, update that read too.

Expect no error from the API about the missing field, so search your code for it directly. Newer Anthropic SDK and `ant` CLI releases send `2026-10-21` by default, which means an upgrade alone can put the script on this response shape.